**Prompt review: a newsletter request to Claude, before and after**

A colleague drafted this prompt for Claude, with Slack, Google Drive and Gmail already enabled in Settings > Connectors:

```
Summarize what's been going on at my company.
```

**Comment 1: no time frame, no format.** A newsletter request should say which week to cover, identify the channels or topics that matter most, and ask for an interactive publication with visualizations of data and trends. The draft does none of these.

**Comment 2: no channels.** Specific Slack channels can be named outright, and the prompt can add a clause asking Claude to include any other channel where major decisions happened.

**Comment 3: no design language.** Claude may default to more basic formatting when the look is left undescribed. Phrases such as "print-like typography" and "institutional publishing elements" steer it toward the style of digital publications and online news sites.

The revision borrows from Claude Academy's example prompt:

```
Create a weekly digest for Oct 14-20 for my company.

Pull information from relevant channels in my Slack, such as
#company-announcements, #product-updates, #leadership, and any
other channels where major decisions happened.

Make it an interactive publication with data visualizations.

Go for a British newspaper aesthetic: no gradients, shadows,
rounded corners, or bright colors. Print-like typography with
tight leading. Include institutional publishing elements—
standfirsts, pull quotes with left borders, desk attributions,
sourced charts using Chart.js.
```

The last paragraph works in two directions. It rules out four visual habits (gradients, shadows, rounded corners, bright colors) and it lists what to include. Leading is the spacing between lines, a standfirst is the short introduction under a headline, and Chart.js is the library requested for the charts.